**How to write the title, description, date and categories for a Claude Cookbooks registry entry**

The file `.claude/commands/add-registry.md` in anthropics/claude-cookbooks is a slash command described as "Add a new notebook to registry.yaml". It instructs Claude to create a `registry.yaml` entry for the notebook named in the prompt. These are its directions for four of the entry's fields.

1. **Set the `title`.** Extract it from the notebook's first heading, or create a title that is concise and descriptive. Existing entries serve as examples of the style.

2. **Write the `description`.** Keep it to one or two sentences, about 15-20 words, that summarize what the notebook teaches. The focus belongs on what the user will learn or build.

3. **Fill in the `date`.** Use today's date in YYYY-MM-DD format. The template entry puts the value in quotes:

```yaml
  date: 'YYYY-MM-DD'
```

4. **Choose the `categories`.** Select one or two that best match the notebook's primary focus. The command offers 13 options:
   - Agent Patterns
   - Claude Agent SDK
   - Cybersecurity
   - Evals
   - Fine-Tuning
   - Multimodal
   - Integrations
   - Observability
   - RAG & Retrieval
   - Responses
   - Skills
   - Thinking
   - Tools

In the template, categories are written as a YAML list:

```yaml
  categories:
  - Category Name
```

The entry also needs a `path` and an `authors` list before it is complete.